**Referencing something your repository doesn't define**

Sometimes a Claude API agent or skill exists outside the files you manage, so no file path can name it. In a project synced with `ant apply` (`ant` CLI 1.30.0 or later), write the resource's ID, which begins with `agent_` or `skill_`, where you would otherwise put the path. A value that `ant apply` doesn't resolve itself, such as the object `{type: anthropic, skill_id: xlsx}`, passes through to the API unchanged.